**The first entry of `inferenceModels` is the default model**

In Claude Desktop on third-party (3P), `inferenceModels` lists the models in the picker, and its first entry is the default model. New chats, tasks, and Code sessions begin on that model until a user picks another one. With this Amazon Bedrock list, the default is `us.anthropic.claude-sonnet-5`:

```json
{
  "inferenceModels": [
    "us.anthropic.claude-sonnet-5",
    "us.anthropic.claude-opus-5"
  ]
}
```

If the `deniedModels` key turns off the first model, the next model that isn't turned off becomes the default.